Reading, writing, moving and editing files on a user's computer, along with creating and listing directories, is handled in the Desktop Commander extension for Claude by a set of named tools. For reading there are `read_file` and `read_multiple_files`; for writing, `write_file` and `write_pdf`; for directories, `create_directory` and `list_directory`; and the remaining file tools are `move_file`, `get_file_info` and `edit_block`.